**My approval gate lets a plugin through whenever `content_scan.assessment != "fail"`. A colleague says that's too loose. Is it?**

Yes, because that test passes plugins with no verdict. In the Claude Enterprise Plugins API, `content_scan.status` is `processing` during the scan, `completed` when it's done, or `errored` when no result can be reported. Unless `status` is `completed`, `assessment` is `null`, which your condition accepts.

A completed scan has one of four assessments:

- `pass`: nothing found.
- `warn`: something found that doesn't block use, or a failed scan that was allowed in claude.ai.
- `fail`: something found that blocks use.
- `unknown`: no verdict.

Your gate therefore also admits `unknown` and allowed failures. If you mean "nothing found", require `pass`.